`quickEntryDefaultShortcut` is a Claude Desktop setting for third-party (3P) deployments, added in v3.1623.0 on 2026-10-20. It sets the shortcut for Quick Entry, and the value `off` means no shortcut at all. The setting works as a default: it applies to users who have not chosen a Quick Entry shortcut of their own in Settings.